**Q: Social studies standard lookup in the differentiation skill: is the state really mandatory?**

Yes. Anthropic's `k12-lesson-differentiation` skill has Claude resolve a Social Studies standard in the Learning Commons Knowledge Graph with the `find_standard_statement` tool, and `jurisdiction`, the U.S. state, is required for this subject. The reason is that the graph's `Multi-State` jurisdiction carries no Social Studies standards. Claude passes `academicSubject="Social Studies"` together with `jurisdiction="<state>"`. If the lesson being adapted names a standard code, the search uses that code:

```
find_standard_statement(code=<code>, academicSubject="Social Studies", jurisdiction="<state>")
```

Without a code, the skill's general procedure starts with a keyword search through the same tool, using the `keywords` list, and the state is still passed for Social Studies.